**From $516.00 at list to $412.80 after discounts**

Consider a row of Claude spend worth $516.00 at list prices and $412.80 once discounts are taken, with no credits subtracted yet. The beta Usage and Cost Analytics API expresses it in cents, as strings with six decimal places:

```json
"cost": {
  "currency": "USD",
  "amount": "41280.000000",
  "list_amount": "51600.000000",
  "requests": null
}
```

Dividing by 100 gives dollars, and USD is the only currency reported. On `GET /v1/organizations/analytics/cost`, the post-discount, pre-credit figure is named `amount` and the list-price figure `list_amount`.